**Why one Sentry sign-in is not enough**

An OAuth session created inside Claude Code belongs to Claude Code and is not shared. Signing in through `/mcp`, the step to take when the Sentry plugin's `sentry` server shows as unauthenticated, therefore covers only the plugin. Sessions that a webhook starts draw on a different credential, held in an Anthropic vault, and it needs its own approval. Hence the two Sentry authorizations in the setup of the sentry-autofix quickstart for Claude Managed Agents, in anthropics/claude-quickstarts.